A research editor at a small brokerage wants every analyst's post-earnings note to arrive as a Word document with the same layout, and she is looking for a written standard to start from.

Anthropic's GitHub repository anthropics/financial-services has one. The earnings-reviewer agent plugin contains a skill called earnings-analysis, and that skill carries a reference file at `plugins/agent-plugins/earnings-reviewer/skills/earnings-analysis/references/report-structure.md`. The file provides page-by-page templates and formatting requirements for an earnings update report produced as a DOCX.

She should read its tables as layouts only. Entries such as `$X,XXX`, `+XXbps` and `[Segment A]` are placeholders to be filled with a given company's figures, and they describe no real results. The repository's README adds that its agents draft analyst work product for review by a qualified professional.